`BetaBundleAttachmentNotSupportedErrorDetails`, `BetaBundleLimitExceededErrorDetails`, `BetaBundleOnCallErrorDetails` and `BetaPluginLimitExceededErrorDetails` are error-details objects in the beta Claude Tag API that relate to bundles and plugins. Their `error_code` values, in the same order, are `bundle_attachment_not_supported`, `bundle_limit_exceeded`, `bundle_on_call` and `plugin_limit_exceeded`. The bundle limit object, for example, has this form:

```json
{"error_code": "bundle_limit_exceeded"}
```